"Build, deploy and host apps." is the tagline that one plugin in the Claude marketplace uses to sum up its purpose. The three verbs cover making an application, releasing it and keeping it running somewhere. The entry with this tagline is Catalyst by Zoho, and it can be added to Claude from its marketplace page.